**I want my Claude Managed Agents agent to consult another model mid-turn while keeping its delegates and workflows. How do the three fit together in Python?**

What you describe is an advisor, and it is the third member of the same `multiagent` block:

```python
multiagent={
    "type": "multiagent_20261001",
    "workflows": {"type": "enabled"},
    "subagents": {"type": "enabled", "predefined_agents": [...]},
    "advisor": {"type": "enabled", "model": ...},
}
```

On the `multiagent_20261001` type, the `advisor` member is the only place for it. Never write a `{"type": "advisor"}` entry in `subagents.predefined_agents`, the roster of agents that receive delegated tasks. An agent created without the member has its advisor disabled. The type needs the `managed-agents-2026-04-01` beta header, which the SDK adds. On Amazon Bedrock, advisor models are not available and only the `coordinator` type is accepted.